A developer who wants to read the instructions that Claude Sonnet 5.5 runs under on claude.ai or in the Claude apps can look them up directly, because Anthropic makes that system prompt public. The text sits among the release notes for Claude Platform, on a page devoted to this one model version: https://platform.claude.com/docs/en/release-notes/system-prompts/claude-sonnet-5-5.